# Questions and Answers on the diligence-issue-extraction Skill

The diligence-issue-extraction skill is part of the corporate-legal plugin in Anthropic's claude-for-legal repository. It extracts issues from a virtual data room (VDR) for M&A diligence.

**How do yellow and green findings differ?**
Where the house scheme is red/yellow/green, yellow covers solvable issues that still need attention: a required consent that is likely obtainable, open source that needs remediation, or employment classification risk. Green items are noted for the file. They match the reps (representations) and call for nothing beyond the rep itself.

**Which corporate approvals does the skill look for?**
Among approvals a deal needs to close, it names §280G cleansing votes, required stockholder consents, required board resolutions, appraisal-rights notice periods and conversion mechanics. When passing one to the closing-checklist skill, Claude is instructed to describe the action, its approval threshold, its statutory or charter source, and its timing constraint.

**Does buying assets leave the seller's liabilities behind?**
Not necessarily, the skill notes. The "de facto merger," "mere continuation" and "product line" doctrines can move liability to the buyer even in an asset deal. The skill says this analysis surprises buy-side clients who believe they are buying assets clean.

**How does the output end?**
It closes with a next-steps decision tree, and the lawyer chooses from it. The default branches are draft the X, escalate, get more facts, watch and wait, and something else. Claude is told to adapt these five to the extraction just completed, since they are a starting point and not a lock-in.

**When is a dashboard offered?**
The offer comes when more than about 10 issues surfaced or whenever the user asks. It includes counts by severity and by house category, plus a sortable grid listing each issue's materiality, category and VDR source.